**Our conversations run very long. What does Claude Models on Google Cloud (Anthropic managed) offer for managing context, and how much of it is beta?**

Most of it is beta. On this offering, the Anthropic-run Claude API accessed through a Google Cloud project, mid-conversation system messages are available without a beta label. These context and conversation features are available in beta:

- Context editing
- On-demand compaction, with the tool runner compaction helper
- Threshold compaction
- Message threads
- Resumable Messages
- Mid-conversation tool changes
- Turn-scoped system messages

The last two belong to the mid-conversation system messages feature, so the parent feature is non-beta while those two extensions are beta. Both compaction variants are offered. Each feature's page lists its supported models under **Availability**.